# Serving an MCP App's HTML from the server

A host can only render an MCP App (interactive UI shown in a Claude conversation) if the MCP server offers the HTML as a resource. In the JavaScript MCP Apps quickstart, that registration sits in the `buildServer()` function and comes ahead of `return server;`. You pass the server object first, then a name (`'Dice view'`), the `ui://` URI, metadata carrying a description, and finally an async function that produces `contents`. The helper that accepts these five values is `registerAppResource` from the 1.x MCP Apps SDK. `DICE_HTML` below is the page's HTML string.

```js
const DICE_UI = 'ui://quickstart/dice';

function buildServer() {
  const server = new McpServer({ name: 'quickstart-server', version: '1.0.0' });
  // ... tool registration ...
  registerAppResource(server, 'Dice view', DICE_UI, { description: 'Interactive view for roll_dice' }, async () => ({
    contents: [{
      uri: DICE_UI,
      mimeType: RESOURCE_MIME_TYPE,
      text: DICE_HTML,
      _meta: { ui: { csp: { resourceDomains: ['https://unpkg.com'] } } },
    }],
  }));
  return server;
}
```